A game studio keeps its cluster manifests in Git and applies them with Kustomize, including the MCP tunnel that connects Claude Enterprise to its build tracker. The tunnel's certificate authority (CA) is nearing expiry. The engineer sees replacement steps written for Helm and for Docker Compose and wonders which apply to a team that runs neither.

For Claude Enterprise MCP tunnels, every install made with `kubectl apply` or Kustomize uses one procedure: replacing the CA of your server certificate, the case in which a server certificate was supplied at deployment. It follows the Helm version of those steps.

The broader rule covers Argo CD as well as `kubectl apply` (Kustomize included): use your tool's own instruction where a step has one, and the Helm instruction wherever it doesn't. The studio therefore works through the Helm steps of the server certificate procedure.